Plain text labels are not the only way to present AskUserQuestion options in a Claude Agent SDK app. When an app opts in to `previewFormat: "html"`, every option comes with a styled HTML mockup, which can be displayed as a visual preview card. Anthropic shows this in a branding assistant called AskUserQuestion Previews, one of the demos in `anthropics/claude-agent-sdk-demos`. The code is meant for local development rather than production deployment or use at scale.